To try Anthropic's sample Claude insurance assistant in a chat window, you run one command:

```bash
streamlit run app.py
```

The Python file named in that command needs three things from elsewhere. The interface framework arrives through `import streamlit as st`. The class that wraps the Anthropic SDK arrives through `from chatbot import ChatBot`. The task instructions arrive through `from config import TASK_SPECIFIC_INSTRUCTIONS`. The code that assembles the chat interface from these pieces is the function `main()` in `app.py`.